**Q: I've wired up a few MCP servers before and like to know the tool surface up front. What exactly does Ontra's expose?**

Five tools. The Ontra MCP Server, listed as the Ontra plugin in the Claude marketplace, lets Claude and other AI tools query a user's Ontra data directly. Its marketplace listing names these tools:

- `atlas_list_accounts`
- `atlas_search`
- `atlas_get`
- `atlas_discover`
- `system_info`

Four of the five share the `atlas_` prefix, followed by `list_accounts`, `search`, `get` or `discover`. The fifth, `system_info`, is the only one without that prefix. Together they make up the full tool list that Ontra's listing gives for the server.